Zero Data Retention is not a condition that healthcare customers must meet in order to sign a business associate agreement, or BAA, for building on the Claude API. Anthropic says such customers can sign the BAA without that requirement. The product to which this applies is the Claude Platform, one of two Anthropic products with a HIPAA-ready option, the other being Claude Enterprise.